A business development lead at a landscaping company has notes for a client proposal but cannot get the first paragraph written. She wonders how common it is to bring a stalled draft to an AI tool.

It was the second most common kind of use in Anthropic's May 2026 sample of Claude Cowork sessions. Content creation and copywriting accounted for 16.4%, less than half the 33.4% share of the leading category, business process and operations. Anthropic described the category as synthesis-intensive business communications work: producing drafts, slide decks, posts and proposals. It said a blank page is often the first barrier to getting started, and called Claude Cowork a useful tool for threading thoughts and information into a rough draft. According to Anthropic, these tasks cross roles, including marketing, communications, business development and project management.